# Code Review: Python Claude Agent SDK Structured Output Handler

The submitted code uses the Python Claude Agent SDK's `output_format` option, which asks the agent for JSON validated against a schema and delivers it as `structured_output` on the `ResultMessage`.

```python
async for message in query(prompt=prompt, options=options):
    if isinstance(message, ResultMessage) and message.structured_output:
        print(message.structured_output)
```

**Comment 1: `is_error` is never checked.** A result can carry `is_error` set to true when, for example, the last model request was refused or hit an API error. A `structured_output` value on that kind of result must not be used, even when the subtype reads `success`. This code would print it anyway.

**Comment 2: the retry error has no branch.** The subtype `error_max_structured_output_retries` signals that several attempts left no valid output. Either validation kept failing, or a model fallback retracted the output and no retry succeeded. Report it separately.

**Comment 3: there is no `try/except`.** A single-shot `query()` raises once it has yielded an error result. By then any subtype branches have run, but the exception still needs a handler. Connection and process failures produce no result message, so checks inside the loop cannot catch them.

Suggested revision:

```python
import asyncio
from claude_agent_sdk import query, ClaudeAgentOptions, ResultMessage

schema = {
    "type": "object",
    "properties": {"headquarters": {"type": "string"}},
    "required": ["headquarters"],
}


async def main():
    try:
        async for message in query(
            prompt="Find where Anthropic is headquartered",
            options=ClaudeAgentOptions(
                output_format={"type": "json_schema", "schema": schema}
            ),
        ):
            if isinstance(message, ResultMessage):
                if (
                    message.subtype == "success"
                    and not message.is_error
                    and message.structured_output
                ):
                    print(message.structured_output)
                elif message.subtype == "error_max_structured_output_retries":
                    print("Could not produce valid output")
                else:
                    print("Run ended with an error or without a structured output")
    except Exception as error:
        print(f"Session ended with an error: {error}")


asyncio.run(main())
```

The final `else` covers the remaining outcomes: some other error, or a missing structured output.